Thesis-tracker, a skill in the equity-research plugin of Anthropic's anthropics/financial-services repository, is intended for three situations: updating an investment thesis with new information, reviewing the rationale for a position, and checking whether a thesis is still intact. Its description lists the phrases that trigger it: "update thesis for [company]", "is my thesis still intact", "thesis check", "add data point to [company]" and "review my positions".